**Is "Claude in Amazon Bedrock" the same thing as the InvokeModel API as far as per-message effort goes? I'm targeting Claude Opus 5.6.**

They have different model lists, and Claude Opus 5.6 is on only one. Per-message `effort` (beta, set in a system message's `output_config`) works through the Bedrock InvokeModel API on Claude Opus 5.5, Opus 5.6, Sonnet 5.6, Fable 5.1, Fable 5.2 and Mythos 5.2. Put the beta value in the request body's `anthropic_beta` array:

```json
"anthropic_beta": ["mid-conversation-output-config-2026-07-01"]
```

Claude in Amazon Bedrock supports the feature on three models: Claude Opus 5.5, Fable 5.1 and Mythos 5.1. For Opus 5.6, use InvokeModel. Only Opus 5.5 and Fable 5.1 appear on both lists.